There are two ways to step back from single sign-on (SSO) on Claude Team plans, Enterprise plans and Claude Console organizations, and their consequences differ. If the goal is to let people choose between "Continue with email" and "Continue with SSO", it is enough to turn off the enforcement toggles, **Require SSO for Claude** or **Require SSO for Console**. If the goal is to remove SSO entirely, the SSO connection itself must be deleted, an irreversible step performed through "Manage SSO" and "Delete connection" after both toggles are off.